**Q: We have an old Windows-style drawing program at work. It has no API and no command line, and someone spends every Friday clicking through it to export PDFs. Can Claude do anything with software like that?**

Yes, this is the problem that computer use, a capability of Claude through the Messages API, is built for. Ordinary API tools can't reach such an app because it exposes nothing for them to call. It offers only windows and buttons. With computer use, Claude operates those windows and buttons as a person would: it looks at screenshots of the desktop, then decides what to click and which text to type. For your export, that could mean clicking the project number field, typing the number, opening the project and clicking the export button.